**Is a deprecated Claude model just as good until its last day?**

*Our model got marked deprecated, but calls still succeed. I assume nothing changes until the shutoff, so we can leave production alone for now?*

That assumption is only half right. A deprecated Claude model is still functional, which is why your requests go through, but Anthropic no longer recommends it and warns that deprecated models are likely to be less reliable than active ones. "Active" is the status for models that are fully supported and recommended for use.

To keep the highest level of support and reliability, move the workload to an active model. Anthropic provides a recommended replacement for a deprecated model, and that is a natural first candidate to test.